**Q: Would placebo rates and regulatory timelines count as claims to check in a Clinical Trial Forecast report? I assume so, but I want to be sure.**

Yes, provided they carry a recommendation or an estimate. The claim-extraction prompt of the Clinical Trial Forecast skill, in Anthropic's `anthropics/life-sciences` repository, asks Claude to extract every quantitative fact that meets that condition, and it names the kinds: trial design facts, prior-phase results, placebo rates and attrition, precedent effect sizes, attenuation factors, failure-mode rates, regulatory rules and timelines, and costs. Both of your examples appear on that list.